**Q: People who use Claude through our platform sometimes ask how to get into Anthropic programs. What do I point them to?**

Send them a link to the Verification Portal. This is the route when an end customer, meaning a customer who uses Claude through your product or platform, wants to use an Anthropic program through your platform. The Cyber Verification Program is one example of such a program. Sending the link is one of the tasks associated with Claude API user profiles, the feature that lets Anthropic tell each end customer's API traffic apart from your own usage and from the traffic of your other end customers.